**Q: Sometimes I just want to poke at the Claude API from my terminal without creating a project. Does Anthropic ship anything for that, and where do I get it?**

Anthropic's official command-line tool for the Claude API is called `ant`. It is designed for two situations: interactive use, which is what you describe, and shell scripting. The `ant` CLI offers typed flags and response transforms. Releases are published in the GitHub repository `github.com/anthropics/anthropic-cli`, and the latest version is `2.24.0`. The repository name and the command name differ, so look for `anthropic-cli` on GitHub and expect to type `ant` at the prompt.